Editing the request alone leaves a computer use migration to Claude Opus 5.6 half finished. The loop that executes actions needs three updates too. It has to go through all of a turn's `tool_use` blocks, since a turn can contain several actions. The action comes from a block's `name`, so lookups of `input.action` have to go. Each result echoes the `toolset_name` (`toolsetName` in Java and PHP, `ToolsetName` in C# and Go) of the block it answers. On the request side, the old version's beta header is dropped and the tool declared is `computer_toolset_20260801`.